# Sessions and transcripts in the Compliance API

The Compliance API lets compliance reviewers list the sessions that users run in Claude apps and agents, such as Claude Cowork and Claude Code, and read their transcripts. Only Claude Enterprise organizations can use these session endpoints, and coverage of some products is in beta. The endpoints support two kinds of work: eDiscovery (electronic discovery) exports and data loss prevention (DLP) enforcement.

Two terms organize the feature. A *session* is one conversation with Claude. A *transcript* is what happened in that conversation, in sequence: the user's prompts, the assistant's responses, and the tool calls with their results. A Claude Code transcript therefore shows the tools that were called and what they returned, in addition to the messages exchanged.

Sessions are divided into two endpoint families, mostly by where they run. The local family, at `/v1/compliance/apps/sessions/local`, returns sessions that run on users' machines. The remote family, at `/v1/compliance/apps/sessions/remote`, returns sessions that run in the cloud in Anthropic-managed environments. Two groups extend the remote family past that definition. Claude Tag sessions that run on a self-hosted runner pool are returned there, and so are sessions in the new projects experience, wherever they run. Coverage of both groups is in beta.

For retrieving session content, Anthropic recommends the Compliance API. Alternatives based on OpenTelemetry exist for two products: Cowork has its OpenTelemetry logging, and Claude Code has Claude Code monitoring.